**Generator bug or spec bug? Classifying faults in the Anthropic Python SDK**

When a real API response fails to parse with the generated types of the Anthropic Python SDK, the fault counts as a bug in the OpenAPI spec. When generated retries, serialization or SSE parsing break, the fault counts as a bug in the generator. The spec is also the origin of the model name found in `tests/api_resources/`, which is taken from its `example`. The CLAUDE.md of anthropic-sdk-python groups these cases under one instruction, which is to fix generator-owned behaviour upstream.